**How to brief Claude for a volunteer program**

These steps follow the example prompt in Claude Academy's volunteer management use case, where a nonprofit asks Claude for a full set of volunteer program documents.

**1. State who you are and what is broken.** The example opens with a nonprofit that offers tutoring and reading programs to elementary students. It has 45 volunteers, outdated role descriptions, inconsistent onboarding and volunteer records in scattered spreadsheets.

**2. Itemize what you want.** List the deliverables under separate headings. The example has four: role descriptions, an onboarding system, communication templates and a tracking system, each followed by its components.

**3. Add program specifics.** The example notes that volunteers range from college students to retirees, that most give 2-4 hours per week, that all roles require background checks and role-specific training, and that the program serves 200 students across 3 schools.

**4. Set the standard.** Ask for clear formatting, a warm but professional tone, and enough detail to use the documents immediately without extensive revision.

**5. Supply context** so the results match your organization's needs and brand:

- Organization name, mission and program overview
- Volunteer roles and responsibilities
- Volunteer numbers and the student or client populations served
- Training requirements and background check policies
- Branding, logos or style guides, if available
- Communication preferences and organizational culture
- Current background check providers

Existing files can carry much of this information. The example's context includes two PDFs: an organizational overview, and a volunteer program handbook with role descriptions.